A records specialist has just been made responsible for her office's Claude users. She has the web address that her agency uses for Claude, but she doesn't know where the management screens are and has been searching the menus of Claude Desktop.

The Claude for Government portal opens in a browser. She types her agency's Claude for Government address and adds `/gateway` to the end of it. The portal has three views, named Tenant, Organization admin and Account, and her role determines which ones she can reach. If she is an owner of her organization, the group of users who share seats and policies, she lands on the organization admin view. A member with no administrative role who opens the same `/gateway` address lands on their account view.